A team generating a large code scaffold, or extracting data exhaustively in one pass, wants a single reply that is unusually long. The same is true of a long chain of reasoning, a full set of technical documentation or a manuscript as long as a book. Claude Platform addresses these long single-turn responses with a beta that works only on the Message Batches API, and only with models that have a batches ceiling in the output limits table. It is called extended output, and the header `output-300k-2026-03-24` enables it.